**`session.status_idle` with `end_turn` after an interrupt, and when it goes missing**

`session.status_idle` is the event that tells a Claude Managed Agents (beta) client the agent has stopped and awaits input. Once the agent applies an interrupt, the stream carries the `user.interrupt` event, and the turn then ends with this idle event. Its `stop_reason.type` is `end_turn`, exactly what a turn that completes on its own reports. Open workflow runs are the exception to watch. The interrupt ends none of them, and a run that is running can keep the session `running`, so the idle event might not arrive.